Every review day, a front-end lead named Aisha shuttles information between three tools: she reads pull requests in GitHub, compares them with the library in Figma, and retypes her findings into Slack. The comparison is useful, but the copying eats the afternoon.

For a design drift review in Claude Cowork, which flags where UI departs from the design system, she adds a connector for each tool she wants Claude to use. The GitHub connector lets Claude read open PRs that touch UI and post the drift report as a review comment. With Figma connected, Claude uses the published library as the source of truth for tokens and components. Slack is optional, and it lets Claude post the daily drift summary to the design-system channel for triage. Aisha controls the permissions and access for these tools.